# Worked example: four plugin levels in one Claude Desktop on 3P marketplace

Acme's plugin marketplace, a `marketplace.json` catalog on GitHub, serves devices that run Claude Desktop on 3P. IT wants `deploy-guard` to be mandatory, `expense-policy` to be installed by default, `old-reports` to be retired, and everything else to be optional. All devices run Claude Desktop 20.3155.0 or later, which per-plugin levels require.

```json
{
  "source": "github",
  "repo": "acme-corp/claude-plugins",
  "ref": "a1b2c3d4e5f6a7b8c9d0e1f2a3b4c5d6e7f8a9b0",
  "credentialKind": "userGit",
  "installationPreference": "by_plugin",
  "plugins": {
    "deploy-guard": "required",
    "expense-policy": "auto_install",
    "old-reports": "not_available",
    "*": "available"
  }
}
```

The keys under `plugins` are the names from `marketplace.json`, with matching letter case. The `plugins` field itself is valid only because `installationPreference` is `"by_plugin"`.

* **`deploy-guard` and `expense-policy`** behave as they would if the whole marketplace had that value. The first can't be uninstalled or disabled, and the second stays uninstalled if a user removes it. Both levels need the same pin as at marketplace level. Here the full commit SHA in `ref` is the pin.
* **`old-reports`** is hidden, and Claude Desktop stops loading it for users who have it already.
* **`"*"`** covers every plugin that the list doesn't name. Had IT left it out, users could install those plugins themselves, unless `marketplace.json` on a trusted origin sets another level.

Typos fail in two different ways. Writing `"deploy-guard": "requird"` gives a level that Claude Desktop can't read, so the plugin is hidden. Writing `"deploy-gaurd": "required"` names no real plugin, so the level does nothing and `deploy-guard` falls under `"*"`, becoming merely available. The **Validate** button in the in-app configuration window finds such names.